**Can I trust the tier name on the Claude Console's Rate limits page?**

That depends on your platform. The page at `platform.claude.com/spending/rate-limits` shows your organization's tier and current limits. The exceptions are Claude Platform on AWS and Claude Models on Google Cloud (Anthropic managed): there it shows **Custom tier** for every organization, whatever its real usage tier.

On those two platforms, don't read the label as "no spend cap". The monthly caps still hold: $500 USD for Start, $1,000 USD for Build and $200,000 USD for Scale. Some details work differently per platform, including how spend is counted and how you raise the cap, so check the spend limit rules for the platform you use.